**Buckets in one project, Claude calls in another**

Enterprise Frontier Safeguards (EFS, beta) on Google Cloud allows the buckets to live outside the project that calls Claude, so each region's entry carries a bucket name and a project number copied from Terraform's output. Here a platform without its own encryption key saves an `eu` bucket using the Python SDK:

```python
client = anthropic.Anthropic()

controls = client.beta.organization.providers.google.projects.data_controls.update(
    "123456789012",  # project that calls Claude
    storage={
        "type": "enabled",
        "buckets": {
            "eu": {
                "project_number": "BUCKET_PROJECT_NUMBER",
                "bucket_name": "YOUR_BUCKET_EU",
            },
        },
    },
)
```

With a registered key, the same `data_controls.update` call adds `cmek={"type": "enabled", "external_key_ids": {"eu": "ekey_..."}}`.